**Listing form fields, approvals and users**

Form fields can be approached from four angles, judging by the tool names: the fields (`listFormFields`), their options (`listFormFieldOptions`), their values (`listFormFieldValues`) and values by task (`listFormFieldValuesByTask`). Approvals and users get one tool each, `listApprovals` and `listUsers`. The integration providing these six listing tools to Claude is Process Street, as published on the Claude marketplace at claude.com.